An `issuer_url` that starts with `http://` prevents self-hosted Claude Managed Agents 0.20.0 from starting, and the issuer must be moved to HTTPS. The same rule covers the secret manager address: switch it to `https://`. Check variables as well, because an address set in one such as `AWS_ENDPOINT_URL` needs the `https://` form too. Review these values when upgrading from 0.17.0 or earlier.